**Retrying a linked billing `402` or `403`**

A `402` or `403` in linked billing, part of the Claude Platform OAuth beta, isn't cleared by repeating the same request while its cause lasts. The first seconds of a new connection are the exception. A connection is the record that ties a customer's Claude organization to one of your user profiles. It usually works at once but can take about 10 seconds after the code exchange. If a connection that new returns `user_profile_billing_not_authorized`, wait until about 10 seconds have passed since the exchange, then send the request once more.